**`--threshold <0..1>` in `claude plugin eval`**

`--threshold` sets the passing score for cases in Claude Code's `claude plugin eval` command, which tests a plugin against a suite of prompts and graders. It takes a value from 0 to 1 and defaults to `1.0`. A case passes when its with-arm score, the score from runs with the plugin loaded, is at least the threshold. One case below it is enough to make the command exit 1. The command needs Claude Code v2.1.269 or later.